Someone hunting for their private Model Context Protocol (MCP) server entries in Claude Code may find that the usual path doesn't apply. A Windows user should look in the user profile folder, typically `C:\Users\YourName\.claude.json`, written generically as `%USERPROFILE%\.claude.json`. A user whose shell sets `CLAUDE_CONFIG_DIR` should open that directory and look for `.claude.json` there. Both locations stand in for the file normally written as `~/.claude.json`, which holds servers added at `local` or `user` scope.